Nine design parameters, three failure modes and a trust-surface check make up the Legal Skill Design Framework, as the cold-start interview of the legal-builder-hub plugin summarizes it. A user who wants to measure a skill against that framework can do so from inside the plugin, which is published in the GitHub repository anthropics/claude-for-legal. The command to run is `/legal-builder-hub:skills-qa`.